**Where the colors and grid rows are**

Aiko, a front-end developer, is drawing a context-usage chart for a study app built on the TypeScript Agent SDK. She looked in the `/context` result for `color` and `gridRows` values to reuse, found neither, and wondered whether her message had arrived incomplete.

Nothing is missing. The object she received is `SDKContextUsage`, the structured `/context` report carried as `context_usage` on an `SDKAssistantMessage`. It holds only the data needed to render the usage breakdown, such as token totals and the `categories` rows. Display fields such as `color` and `gridRows` are what separate it from a different type, `SDKControlGetContextUsageResponse`.

With `SDKContextUsage`, Aiko picks her own palette and layout and feeds the token counts into them. The type is exported by Agent SDK v0.3.232 and later.